`shopping_agent_sdk`, the Agent SDK runtime of the shopping agent in `anthropics/commerce-agents`, spans two sides. The Claude Agent SDK starts the Claude Code CLI, which runs the loop, caching and a `Skill` tool that reads `.claude/skills/<flow>/SKILL.md`. That CLI sends `mcp__storefront__*` calls to the host process. There, `shopping_tools.py` acts as an in-process MCP (Model Context Protocol) server over `ShoppingToolExecutor`. Behind it sits the `StorefrontBackend`, which is `MockRetail` by default and the deployment's own backend in production.